# Worked example: an agent meets OpenShell's rules

This example follows a hypothetical team on an API account, the account type listed in Anthropic's Claude changelog entry of Sep 28, 2026. That entry, labeled Beta, announced that NVIDIA OpenShell can serve as the runtime for self-hosted sandboxes in Claude Managed Agents (public beta), controlling what an agent can access and do.

As Anthropic describes it, OpenShell enforces rules outside the agent for four things the agent can reach: tools, files, network connections, and data. Whatever a rule doesn't allow is blocked, and every decision is logged.

Suppose that the team runs an agent in a self-hosted sandbox with OpenShell as the runtime. One rule lets the agent read a project folder, and no rule allows network connections.

| Agent's attempt | Category | Does a rule allow it? | Outcome | Logged? |
|---|---|---|---|---|
| Read a file in the project folder | Files | Yes | Allowed | Yes |
| Read a file in another folder | Files | No | Blocked | Yes |
| Open a network connection | Network connections | No | Blocked | Yes |

The last two attempts fail without anyone having written a rule that forbids them; the lack of a rule allowing them is enough. All three rows appear in the log, since OpenShell records every decision. In each case the enforcement happens outside the agent.

Anthropic's announcement of this integration also disclosed that NVIDIA is an investor in Anthropic.